On the same afternoon, two engineers at a theater chain tried different signers for Claude's link to the seating-plan tools. One submitted a root that browsers already trust and was turned away. The other submitted a subordinate signer, saw no complaint, and then watched every call fail.

Both missed the same rule. An MCP tunnel in Claude Enterprise requires your certificate authority (CA) to be a private, self-signed root. Anthropic refuses a publicly trusted root, which explains the first result. An intermediate CA, one signed by another CA, goes through the upload without an error, yet each request fails when the tunnel has no other CA. That explains the second, and it is harder to spot because the upload looks fine.

The remedy for both is a private, self-signed root dedicated to the tunnel, with ECDSA P-384 if it is newly created.